**A conversation that visits Claude Sonnet 5 midway**

Picture a history built on Claude Opus 5.5 that takes one turn on Claude Sonnet 5 and then returns. Sonnet 5 answers without the Opus 5.5 reasoning, yet Opus 5.5 can afterward read what Sonnet 5 wrote. The asymmetry applies to Opus 4.8, Sonnet 5, Haiku 4.5, and earlier Opus, Sonnet, and Haiku models: all Claude models read their thinking blocks, but they read only each other's. Claude Opus 5 goes one step further, reading that group's blocks and its own.